**Q: I saved my API key under Credentials, but Claude Science acts as though it doesn't exist. I'm working in a shared chat with a colleague, if that matters. Did the save fail?**

The shared chat may be the reason. When Claude doesn't use a saved key in Claude Science (beta), start a new chat that meets all three of these conditions:

- It isn't shared.
- It isn't connected to your own compute, such as a server, lab machine, or cluster.
- It isn't in the new version of projects (beta).

Also open **Settings > Capabilities > Credentials** and look at the entry for the site. If it shows **Needs update**, save the key again. Enter it in **Credentials** or on the card under Claude's reply, never in a message.